**`ended_at` and `results_url` on a Claude message batch**

`ended_at` and `results_url` are two fields of a Message Batches API batch whose values changed with its status in the Claude Cookbook's Python example output (October 8, 2024). While `processing_status` was `in_progress`, both were `None`. After the status became `ended`, `ended_at` held a timestamp and `results_url` held an address of the form `https://api.anthropic.com/v1/messages/batches/{batch_id}/results`. The example batch produced this URL:

```text
https://api.anthropic.com/v1/messages/batches/msgbatch_01GgqTz9XzriGNHzTSGZsJJ8/results
```